Rippit, a plugin listed on the Claude marketplace, lets Claude create what it calls AI tables. An AI table reads every record in a dataset and turns unstructured text into structured columns. The kinds of unstructured text named for this feature are tickets, calls and documents, so free-form content of that sort ends up organized in column form.